A signed-in Common Room user's linked profiles, such as their Salesforce user ID or LinkedIn handle, come back together with the rest of their identity details. Those details are an email or username serving as the login identifier, a full name and display name, a job title and role, and a Persona in Common Room such as AE, SDR, CSM or Manager. As the partner-built Common Room plugin for Claude documents it, all of this makes up the user profile returned by the `Me` object.